**The `options` field of a question (Claude Agent SDK)**

`options` lists the choices for one question in the input of `AskUserQuestion`, the tool that Claude uses in the Claude Agent SDK to ask the user clarifying questions. It is an array of 2-4 choices, and every choice has a `label` and a `description`. In TypeScript, a choice can also carry an optional `preview` field.

```json
"options": [
  { "label": "Summary", "description": "Brief overview" },
  { "label": "Detailed", "description": "Full explanation" }
]
```